**Q: I'm new to the corporate-legal plugin in anthropics/claude-for-legal. Do I have to say the exact words "written consent" for the written-consent skill to be the right one?**

No, that phrase is only one of several cues. The skill's description says to use it when the user says "written consent", "unanimous consent", "board consent", "consent in lieu" or "UWC" (unanimous written consent). It also applies when the user simply describes an action that needs board approval without a meeting, with none of those terms. The argument it expects is a description of the action, which its hint gives as follows:

```
argument-hint: "[describe the action needing board approval]"
```

A request about appointing an officer by board approval with no meeting would therefore fit.